A chess club's results site extracts both players from a game report. The shape of a player is published as a file on the federation's server, so the developer pointed at it by web address, and the request was refused with a 400 error.

Structured outputs, the Claude API's way of returning JSON that follows your schema, allow reuse through `$ref`, `$defs` and `definitions`. An external `$ref` such as `'$ref': 'http://...'` isn't allowed. Copy the definition into the schema and reference it there:

```json
{
  "type": "object",
  "properties": {
    "white": { "$ref": "#/$defs/player" },
    "black": { "$ref": "#/$defs/player" }
  },
  "required": ["white", "black"],
  "additionalProperties": false,
  "$defs": {
    "player": {
      "type": "object",
      "properties": { "name": { "type": "string" }, "rating": { "type": "integer" } },
      "required": ["name", "rating"],
      "additionalProperties": false
    }
  }
}
```

Claude 5.5 and earlier models differ in some rules and limits.